Default is the output style that Claude Code starts in, and it means that no output style is selected. Claude Code adds no style instructions, so Claude works from Claude Code's standard system prompt, which is written for software engineering tasks. The entry `default` is listed by the `/output-style` command alongside the other styles and is selected the same way:

```text
/output-style default
```